Imagine an agent halfway through analyzing the wrong file in a repository. The developer wants to notice the mistake, stop that work and point the agent somewhere else. Claude Managed Agents (beta) allows this because its communication is event-based: an open stream shows what the session is doing, and events sent to the running session interrupt or redirect it. When the session pauses and needs input, the application supplies an answer. The feature that covers all of this is the session event stream.